**`endChat`, `endVideo` and `endScheduledCallback`**

`endChat`, `endVideo` and `endScheduledCallback` are the service-specific methods that end an engagement in the Zoom Contact Center iOS SDK. They make up the first part of cleanup in the iOS SDK lifecycle reference of the partner-built Zoom plugin, in Anthropic's `knowledge-work-plugins` repository. The second part is conditional: an app uses the service's `logout` or uninitialize patterns when its flow design needs them.

```
endChat
endVideo
endScheduledCallback
```